**WezTerm support, and typos in model names**

*Switching to WezTerm. Does Claude Code's terminal setup command handle it? Also, does `/model` check the name I type, or does it take anything?*

Both were covered by releases dated September 10, 2025. Claude Code 1.0.110 added WezTerm support to the `/terminal-setup` command, so WezTerm became one of the terminals that command handled. Claude Code 1.0.111, published the same day, made the `/model` command validate the model names provided to it. These were two separate versions despite the shared date: 1.0.110 for WezTerm and 1.0.111 for model name validation. Check yours with `claude --version`.